**Accept edits permission mode**

Accept edits, settings key `acceptEdits`, is a permission mode in Claude Desktop's Code tab. Claude Code auto-accepts file edits and common filesystem commands such as `mkdir`, `touch`, and `mv`. Outside a cloud session it still asks before running other terminal commands unless they are read-only. The mode is looser in the cloud: in most cloud sessions Claude can run most shell commands and make most file edits without asking. It fits work where you trust the file changes and want to iterate faster.